An infrastructure engineer, Ingrid, is moving her team's provisioning scripts from shell to Go. The old scripts create, look up and enumerate resources at `/v1/tunnels` on the Claude API using raw requests and text parsing.

In the Anthropic Go SDK (anthropic-sdk-go), the beta service `client.Beta.Tunnels` has a typed method for each step. `New` creates a tunnel with POST /v1/tunnels. `Get` fetches one by its tunnel ID with GET /v1/tunnels/{tunnel_id}. `List` enumerates them with GET /v1/tunnels. The first two return `*anthropic.BetaTunnel`, while `List` returns a cursor page, `*pagination.PageCursor[anthropic.BetaTunnel]`. All three also return an error.

```go
// client is an existing SDK client
var params anthropic.BetaTunnelNewParams // fill in first
created, err := client.Beta.Tunnels.New(ctx, params)
fetched, err := client.Beta.Tunnels.Get(ctx, tunnelID, anthropic.BetaTunnelGetParams{})
page, err := client.Beta.Tunnels.List(ctx, anthropic.BetaTunnelListParams{})
```